An IT operations analyst turned on the Enterprise Admin Console option that makes Claude Desktop keep less of its configuration on disk. She heard that this stops crash reporting, so she is surprised to learn that diagnostic data about errors and performance is still being sent.

That behavior is expected. While `disableLocalConfigCache` (boolean, default `false`, since version 2.7032.0) is on, Claude Desktop keeps only the organization ID and restrictions on disk between launches, and the app's crash reporting does not start on those devices. Error stack traces and performance timings are separate: they still leave the devices unless `disableEssentialTelemetry` is on.

To stop the stack traces and timings too, she turns on `disableEssentialTelemetry` as well. She leaves `disableLocalConfigCache` in the Admin Console, because the app ignores that key in an MDM profile, the local configuration file or a bootstrap server's response.